An associate at a law firm gets a practice profile with no reserve, board-memo or ASC 450 (accounting-standard) content, and no solo fee or retainer content either. What remains centers on case work: the case theory, the pivot fact on which the case turns, partner review, and a seed brief showing how the firm writes. In the anthropics/claude-for-legal repository, this firm-world layout is what the litigation-legal plugin's `cold-start-interview` skill produces for the `firm-associate` role.